**One plugin in our inline Claude Code marketplace downloads as an archive from a server that needs credentials. Where do I put them, and why did my custom `Host` header vanish?**

For an inline marketplace, meaning an `extraKnownMarketplaces` entry with a `settings` source, authentication for a plugin with an `archive` source goes on that plugin's entry. Set `headers` for fixed values, or `headersHelper` for a command that prints short-lived ones. Both fields require Claude Code v2.1.238 or later.

The missing `Host` header depends on where the entry lives. If the plugin's entry is in project, local, or `--add-dir` settings, Claude Code removes request-routing and client-identity headers from the ones you set, and `Host` is one of them.